**I review creator content too, so I'd like to know: what did Miro's Influencer Content Reviewer check, and what was left for a person?**

Nicole Judson, Influencer Marketing Manager at Miro, built the Influencer Content Reviewer with Claude Cowork. When an influencer submitted a script or caption, she ran it through as a first pass alongside the event brief: what the creator was supposed to cover, how to reference products, naming conventions, and what was off-limits before the announcement. She said the output cut review time in half and was reliably clean on brand consistency and brief adherence. Judson still handled creative judgment herself: whether content sounded authentic to the creator's voice, whether the story landed, and whether the framing was on-brand without being stiff.